`answers` is the command of the `/math-proof:siege` bookkeeping script (math-proof plugin for Claude Code) that decides which workers' answer files are finished, so the orchestrating session does not read them. For each query stem `{Q}` it prints one of three verdicts: "answered", "partial" or "no answer". "Answered" means that `DIR/{Q}.answer.md`, in the run directory `DIR`, ends with that query's end line:

```
=== END OF ANSWER {Q} ===
```

The per-query lines are followed by a line "TOTAL (n queries): …" that gives the three counts.